# Pairing session: two developers read a raw web search stream

Priya and Tomás are looking at the streamed events from a Claude Messages API request that used the web search tool, which lets Claude look up current web content.

**Tomás:** What made searching possible here?

**Priya:** The request's `tools` contains a `web_search` tool. In the Messages API, `max_uses`, domain lists and `user_location` are set on that same tool.

**Tomás:** After `message_start` I see a text block at index 0.

**Priya:** That carries Claude's decision to search. The call itself opens at index 1:

```sse
event: content_block_start
data: {"type": "content_block_start", "index": 1, "content_block": {"type": "server_tool_use", "id": "srvtoolu_xyz789", "name": "web_search"}}
```

**Tomás:** There is no query in it.

**Priya:** The query follows in a delta that points at the same index:

```sse
event: content_block_delta
data: {"type": "content_block_delta", "index": 1, "delta": {"type": "input_json_delta", "partial_json": "{\"query\":\"latest quantum computing breakthroughs 2025\"}"}}
```

**Tomás:** Then the timestamps show a gap.

**Priya:** The stream pauses while the search runs. When it resumes, a `web_search_tool_result` block starts at index 2.

**Tomás:** Should I look for deltas that carry the results?

**Priya:** Look at the `content_block_start` event, because the results are inside it:

```sse
event: content_block_start
data: {"type": "content_block_start", "index": 2, "content_block": {"type": "web_search_tool_result", "tool_use_id": "srvtoolu_xyz789", "content": [{"type": "web_search_result", "title": "Quantum Computing Breakthroughs in 2025", "url": "https://example.com"}]}}
```

**Tomás:** The index is different, so how do I tie it to the call?

**Priya:** Its `tool_use_id` repeats the `id` of the `server_tool_use` block, `srvtoolu_xyz789`. The index connects the query to its block, and the ID connects the results to the call. Claude's response with citations comes after that.